Since switching its listing writer from Claude Opus 4.6 to `claude-opus-5-6`, a real-estate portal gets a 400 on every request. The developer suspects the custom randomness value, resets it to the default, and sees the same 400.

Resetting does not help, because Claude Opus 4.7 and later refuse any request that carries `temperature`, `top_p` or `top_k`, the default value included. The presence of the field is the problem, and it has to be removed.

In the `anthropic` Python SDK 1.x these are no longer method arguments, so the field to look for sits in `extra_body`, which is merged into the request JSON as-is, or in a batch request's `params` dict, which the SDK forwards.

```python
# 400 on Claude Opus 4.7 and later, whatever the value
client.messages.create(..., model="claude-opus-5-6", extra_body={"temperature": TEMPERATURE})

# Fixed
client.messages.create(..., model="claude-opus-5-6")
```